There are three ways to point at an agent when naming the ones available to subagents or workflows in the Claude Managed Agents beta. The shortest is a bare string such as `"agent_abc123"`. When a version matters, an object carries it, as in `{"type": "agent", "id": "agent_def456", "version": 4}`, and that object is still valid with `version` left out. The third form is `{"type": "self"}`. All of them are entries for `predefined_agents` in the agent's `multiagent_20261001` config, and one list may combine them.